**We set up our EFS bucket with CloudFormation. If I delete the stack to remove Anthropic's access, do I lose the bucket? And can I just redeploy if we change our minds?**

You keep the bucket, but redeploying won't reverse the change. For Enterprise Frontier Safeguards (EFS, in beta) with a customer-owned Amazon S3 bucket, deleting the bucket's CloudFormation stack is how you remove Anthropic's access, which is the last step of retiring the bucket. Both the bucket and its key survive.

The stack's name appears in your deploy command. It is `anthropic-storage-<RoleDigest>`, or `anthropic-storage-<organization ID>` if your setup has fixed role names.

Deploying the template a second time doesn't restore Anthropic's access. Contact your Anthropic account team before you select that bucket for a workspace again.